To find out what changed in the Model Context Protocol (MCP) specification, check the changelog on the MCP website. For a change in process, read the community documentation, and for a technical or governance decision, search GitHub Issues and SEPs. Every MCP decision has a public home of this kind because of the decision record rules in SEP-994, which was created on 2025-07-17.